**I assumed a big cable company like Cox would expect most of its AI payoff to come from cutting costs. Is that how its leadership sees it?**

Mark Greatrex, president of Cox Communications, expected the opposite. In a Q&A with Anthropic published June 25, 2026, he said: "My expectation is that 70 to 80% of the value will come through effectiveness, not efficiency." The figure is his expectation, not a measured result. His reasoning was that Cox sells high-margin services, so if the company can drive volume and revenue growth, that growth will dwarf any cost savings. He said he was looking for demand generation and sales conversion.